**Error constants copied from an early draft**

Hana's team tests a gateway for Model Context Protocol (MCP) traffic. They started months ahead of release and copied three error numbers from a draft of the upcoming specification. Against servers built on the final text, their assertions fail, although the error names match.

The 2026-07-28 revision of the MCP specification renumbered the codes introduced in its earlier drafts, moving them into `-32020` to `-32099`, the range reserved for the specification:

| Error | Draft code | Final code |
|---|---|---|
| `HeaderMismatch` | `-32001` | `-32020` |
| `MissingRequiredClientCapability` | `-32003` | `-32021` |
| `UnsupportedProtocolVersion` | `-32004` | `-32022` |

Hana updates the three constants to the final values. The revision also added `HeaderMismatchError` to the schema. It had previously existed only in the prose describing the transport, so her team can now replace its hand-written definition with the schema's.